`anthropic/maxResultSizeChars` is what an MCP tool uses to raise the size limit that Claude Code applies to results of background MCP tools. The limit is 50,000 characters. Since Claude Code 2.1.346, a background MCP tool's result that is over the limit gets saved to a file, a change that was made in order to use less context.